**When did Lotte Homeshopping's Moni go live, and is it just for fashion?**

Moni, Lotte Homeshopping's Claude-powered AI assistant for product partners, launched in October 2024. Fashion was only the starting point. The assistant initially focused on fashion partners, and as of January 2025 Lotte Homeshopping had expanded it to additional product categories, including home appliances and discretionary items. Anthropic's case study presents that expansion as building on the results with fashion partners, where a survey had found reduced product launch timelines and increased partner satisfaction.